**Two codes compared: `tag_key_archived` versus `invalid_tag_value`**

`tag_key_archived` points at the key, while `invalid_tag_value` points at the value. Both arrive with status `400` in `error.details.error_code` from the Claude Admin API's project tags endpoints, which are in beta. The first says that the tag key itself has been archived. The second says that a value breaks one of the rules for tag values, and the fix is to send a value that follows those rules. Neither code names the tag responsible.